**Platform limit on credit accepted by Claude Fable 5.1**

*Claude Fable 5.2 lists `claude-fable-5-1` as a permitted fallback. Does that mean Fable 5.1 takes credit from any refusal, on any cloud?*

Not on every platform. On Amazon Bedrock and on Claude Models on Google Cloud (Google managed), Claude Fable 5.1 accepts fallback credit only when the credit came from a refusal in the `cryptanalysis` category. Credit from any other category, such as `cyber` or `bio`, isn't accepted by Fable 5.1 on those two platforms.

So if your retry code redeems a credit token on Bedrock or on the Google-managed offering, look at the refusal category before choosing Fable 5.1 as the target. Claude Fable 5.2 also permits `claude-opus-5` and `claude-opus-4-8` as fallback models.